**We already have a half-finished eval for our Claude app. Should I start over?**

*There's a spreadsheet of test cases and a scoring function a coworker wrote, but nothing runs them together. Starting clean feels tempting.*

Keep what you have and build only the missing piece. An eval for a Claude-powered application has three parts: a set of input examples, a way to run the app on each input (the harness or runner), and a way to grade each output. Take inventory of which exist, and count an informal spreadsheet as test cases. Your coworker's scoring function should be wrapped so the runner can call it, with no rewrite. In your case, the new work is the runner. Before any code gets written, state which pieces are reused and which are added.